**Packages installed by the multi-document agents recipe**

The Claude Cookbook recipe "Multi-document agents" (published March 2, 2024) begins its Python notebook by installing three packages:

```python
%pip install llama-index
%pip install llama-index-llms-anthropic
%pip install llama-index-embeddings-huggingface
```

These cover the three parts of the recipe's setup: LlamaIndex itself, the LlamaIndex integration for Anthropic through which Claude serves as the LLM, and the LlamaIndex integration for Hugging Face embeddings. The recipe uses them to build retrieval-augmented generation with one ReAct agent per document.